For a quick terminal check of one organization's security controls on Claude Platform, store a Compliance Access Key in an environment variable and send a plain `GET` with two headers, one authenticating the caller and one fixing the API version:

```bash
curl --fail-with-body -sS \
  "https://api.anthropic.com/v1/compliance/organizations/91012d09-e48b-438e-a489-1bebfd8fa6f9/security_posture" \
  -H "x-api-key: $ANTHROPIC_COMPLIANCE_ACCESS_KEY" \
  -H "anthropic-version: 2026-10-21"
```

The UUID shown is an example value for the organization. This cURL command calls the Compliance API's Security posture results endpoint, with the key in `x-api-key` and `2026-10-21` in `anthropic-version`.